**Q: I'm fairly new to Zoom's API. My guess is that making a whiteboard from an import and checking how the import is going need separate permissions, one write and one read. Have I got that right?**

Yes, that is how the Zoom plugin's granular OAuth scopes reference lays it out. That file, part of the oauth skill in the partner-built Zoom plugin in Anthropic's knowledge-work-plugins repository, lists the OAuth scope (the permission string) for each Zoom endpoint. "Create a new whiteboard by import" uses `whiteboard:write:import` or `whiteboard:write:import:admin`. "Get whiteboard import status" uses `whiteboard:read:import` or `whiteboard:read:import:admin`. An app that both starts an import and checks its status therefore deals with a write scope for the first call and a read scope for the second.